# Review of a change: "Disable Code Mode for all Claude Code users"

**Proposed change.** The organization deploys its Claude Code policy through MDM, that policy sets a policy helper, and some developers connect through Amazon Bedrock. The author wants to block Code Mode, the experimental feature in which Claude runs tool calls from JavaScript it writes, by creating new server-managed settings that contain only this:

```json
{
  "env": {
    "CLAUDE_CODE_EXPERIMENTAL_CODE_MODE": "0"
  }
}
```

**Comment 1 (blocking).** The JSON is correct, but the destination is wrong. Server-managed settings would be a new higher-ranked source, and by default Claude Code would ignore the MDM policy's permission rules and most of its other settings. Add the variable to the `env` block of the existing MDM policy. Server-managed settings should get it too only where they already deliver a policy.

**Comment 2 (blocking).** Developers who set `CLAUDE_CODE_USE_BEDROCK`, or a similar provider variable, in their shell or user settings can start Code Mode without receiving server-managed settings. Because cloud-provider connections are possible here, the block has to arrive through MDM or a managed settings file.

**Comment 3 (blocking).** The policy helper isn't covered. Each `managedSettings` object that the helper already outputs needs the same variable, with the value `0`, in its `env` block.

**Comment 4 (announcement).** The change description says the block is immediate. Users who are inside a Code Mode session remain in it until they exit or restart Claude Code. From then on they start without Code Mode, and they can't resume their Code Mode sessions while the `0` is in place. Tell them both points before deploying.